Data retention of 30 days is required by Claude Fable 5.2 and Claude Mythos 5.2, which are designated Covered Models. Claude Fable 5.1 and Claude Mythos 5.1 carry the same requirement. On the Claude API, a request fails when it comes from an organization or workspace without 30-day retention. The models aren't available under legacy zero data retention (Legacy ZDR) arrangements unless Anthropic expressly authorizes it. An organization with such an arrangement should contact its Anthropic account team or configure retention for individual workspaces.